**Why is the validator rejecting my Claude Code plugin's name as "reserved"?**

The `name` you gave the plugin is one of the reserved names, the ones that would pass as Anthropic's own. When that happens, `claude plugin validate` prints:

```text
Plugin name "<name>" is reserved: it passes as one of Anthropic's own
```

Pick a new `name` that describes what the plugin does, and set it in the plugin's manifest, `.claude-plugin/plugin.json`. After renaming, run `claude plugin validate <path>` against the plugin root again, and repeat until it prints no errors.